**Q: An instruction says to do something "in a workspace with EFS on." We're a platform on Amazon Bedrock. Does that mean our whole AWS account?**

It means the end customer's Bedrock project. Wherever Claude Platform guidance refers to a workspace with Enterprise Frontier Safeguards (EFS) turned on, the Amazon Bedrock equivalent is the project that belongs to that one end customer. EFS is on for each project and off for the account.

Every end customer who uses EFS has their own project in your AWS account, linked to a user profile that identifies them to Anthropic. You enroll a project like this:

```bash
aws bedrock put-trusted-access-program-project-enrollment \
  --program-identifier anthropic-efs \
  --project-identifier "$PROJECT_ID" \
  --opt-in enabled \
  --region us-east-1
```

EFS requests must name both the project and its linked user profile. A missing or different profile produces a 400 error.